**Does dynamic filtering in Claude web search add a code execution bill?**

*Before I switch to `web_search_20260209`: it runs code behind the scenes. Am I paying separately for that?*

No separate fee applies to those calls. Dynamic filtering is the web search feature, present in `web_search_20260209` and later versions, in which Claude writes and runs code to narrow search results before reading them. The Claude API provisions the code execution for this automatically, and calls made through that path cost nothing beyond standard token costs. Note the scope: this covers code execution calls that dynamic filtering makes. On requests that search heavily, the feature also lowers token use, because only relevant content reaches the context window.